**Can the Claude Code sandbox mask credentials that aren't plain strings, such as JWTs or AWS keys? I put some options in my repo's settings and nothing happened.**

Claude Code 2.1.224 (August 7, 2026) added three groups of sandbox credential-masking options:

- `extract` and `onExtractNoMatch` handle structured env values.
- `decode: "jwt"` with `maskClaims` provides JWT-aware masking.
- `awsPairs` and `sigv4` handle AWS SigV4 re-signing.

Two conditions apply, and either could explain your result. The options need `network.tlsTerminate`. They are also honored only from user settings, managed settings, or settings passed with `--settings`, so a repository's project settings are the wrong place for them. Move the options to one of those three places and make sure `network.tlsTerminate` is configured.